Tomás, a grant writer, wants to tidy a crowded project by removing finished work. One old piece of work produced a budget spreadsheet he still needs, so he has been saving copies by hand before removing anything.

In Claude Desktop on third-party (3P), a project chat runs each piece of work as a thread, which is a task of the project. From version 20.3155.0, deleting a thread on the project's page does not normally cost him those files: the app first copies the files that Claude made in the thread to the project's folder, and they stay there. The exception is when the app can't keep the files. In that case it tells the user, before deleting the thread, that the files are deleted too. Tomás should read for that message and save the spreadsheet first if it appears.